# How to activate a Google Cloud Storage bucket for customer-owned storage with the Admin API

Enterprise Frontier Safeguards (EFS), which is in beta, can keep a workspace's Sealed Safety Data in a bucket in your own cloud account. This feature is called customer-owned storage. The Admin API represents your bucket with an External Storage, which is Anthropic's record of the bucket. After you run the Terraform setup file and wait 10 minutes for its grants to take effect, ask Anthropic to check the setup.

**1. Send the activate request.** It has no body. In the Python SDK:

```python
import anthropic

client = anthropic.Anthropic()

storage = client.beta.organization.external_storage.activate(
    "estrg_01SDCCSbTxrXDpWc1phhtcfK"
)

print(f"status: {storage.status.type}")
```

The status becomes `available` when every check passes. Clicking **Test setup** in the Claude Console sends this same request.

**2. If it fails, read the HTTP status and `error.details.error_code`.**

| Response | Meaning | Next step |
| --- | --- | --- |
| 400 with `storage_verification_failed` | A check failed. | Follow each `message` in `error.details.failed_checks`, then resend. |
| 400 with no error code | Anthropic refused the region, project number, or bucket name. | Follow the error's `message`. |
| 503 with no error code | Anthropic couldn't run its check. | Retry in a few minutes. Contact your Anthropic account team if it continues. |

After a failed check, wait 10 minutes before resending if you ran the apply again. When a `message` tells you to create new External Storage, activate the new record instead of the old one.

**3. Refresh an outdated setup if asked.** When the response says the bucket comes from an earlier setup template, add any new Anthropic accounts wherever you listed them. Click **Finish setup**, enter your project's ID, and download the file over the old one. Run `terraform init` and your apply command with unchanged values, wait 10 minutes, and activate again. Answer `no` and contact your account team if the plan fails or would destroy or replace anything.